A package that other projects install, and that wraps the `anthropic` Python SDK, handles the 1.x move from `httpx` to the fork `httpx2` by changing its own import statements. A module that also talks to other services with `httpx` imports both and switches only the SDK-bound objects. What such a package must not do is remap `httpx` process-wide for its users when they import it. That remapping, `httpx2.alias_httpx()`, is reserved for applications.

```python
import httpx   # other services
import httpx2  # objects handed to the Anthropic client
```